**Q: What goes in the header of a hand-built results page for a Claude eval or hillclimb run?**

Make the page identify itself at the very top. For any page you write beyond the report builder's `report.html`, list these items:

- the flow (the eval being run)
- cases x reps, meaning the number of cases and the repetitions of each
- the grader
- the model
- the time the page was built

Of the flow, cases x reps, grader and model, include whichever already exist; an early page may not have a grader yet. Follow with one plain sentence describing what the page shows. When the page presents a score, also explain what that score measures and whether higher or lower counts as better.